**How do I give every session its own sandbox? Claude Managed Agents, self-hosted.**

Three launch methods are available for running one sandbox per session: the Helm chart on Kubernetes, a spawn script, or the SDK poller. If your infrastructure is a Kubernetes cluster, the Helm chart is the one built for it.

This applies to self-hosted sandboxes in Claude Managed Agents, which are in beta. A self-hosted sandbox is where the agent's tool calls execute on infrastructure you control, while Claude runs on Anthropic's side. Each session that targets a `self_hosted` environment enters that environment's queue as a work item, and the sandbox holds a copy of the agent's skills and the session's memory stores for that session.